A technical writer used claude.ai for a year before her employer moved to Claude Desktop on third-party (3P). She is tired of explaining her style preferences again and wants Claude to remember what it already knew about her.

Importing a claude.ai data export can do this in Claude Desktop 20.10192.0 or later, provided that the administrator has turned on `enabled` under `claudeAiImport`. The export can bring the memory that Claude has of her on claude.ai. The import wizard shows a checkbox for that memory, and the checkbox starts out selected if she signed in to claude.ai to get the export.

Claude uses the imported memory right away, including when scheduled tasks run. An administrator who wants that memory kept out does so by turning off memory for everyone.